**Handling an extension mismatch between MCP peers**

A Model Context Protocol (MCP) client and server do not always support the same extensions. When only one of them has a given extension, that peer must handle the gap. It can carry on using what the core protocol defines, and where the extension is mandatory, it can instead refuse the request and return an appropriate error. MCP calls this handling graceful degradation.